**Is there a setting that mirrors custom Agent Skills between claude.ai, Claude Code and the Claude API? I can't find the toggle.**

There's nothing to toggle: custom Skills have no cross-surface sync, and each surface (the API, claude.ai, Claude Code) takes its own uploads and management. An organization that deploys Skills on more than one surface has to implement its own synchronization process to keep the copies consistent. Anchor that process in Git. Maintain the Skill source files there as the single source of truth, make changes in the repository, and have your process carry the Git version out to each surface where the Skill is used.